**What does the code look like for sharing a Zoom immersive layout across participants?**

The Zoom plugin (in anthropics/knowledge-work-plugins) ships sample code for Layers API immersive mode that uses a Socket.io event named `layout-change`. The host emits it with a `participants` array, and each entry holds `uuid`, `x`, `y`, `w` and `h`. Every participant listens for the event, loops over `layout.participants`, and calls `zoomSdk.drawParticipant` for each entry, mapping `uuid` to `participantUUID`, `w` to `width` and `h` to `height`, with `zIndex: 1`.

```javascript
// Host sends layout to all participants via your backend
socket.emit('layout-change', {
  participants: [
    { uuid: 'a', x: 40, y: 100, w: 580, h: 500 },
    { uuid: 'b', x: 660, y: 100, w: 580, h: 500 }
  ]
});

// All participants apply the layout
socket.on('layout-change', async (layout) => {
  for (const p of layout.participants) {
    await zoomSdk.drawParticipant({
      participantUUID: p.uuid,
      x: p.x, y: p.y, width: p.w, height: p.h, zIndex: 1
    });
  }
});
```